# Design note: an activity panel for Managed Agents sessions on Amazon Bedrock

**Goal.** Alongside the chat transcript, show what a Managed Agents session on Amazon Bedrock (beta) is doing. The panel reads the List Events endpoint and filters by type:

```http
GET /anthropic/v1/sessions/{session_id}/events?types[]=agent.thinking&types[]=agent.thread_context_compacted&types[]=agent.thread_message_sent&types[]=agent.thread_message_received
```

**Thinking indicator.** `agent.thinking` tells us that the agent is moving forward through extended thinking. The event carries no reasoning text. Its only fields are `type`, `id` and `processed_at`, so the panel renders a "working" marker with a time and offers nothing to expand. The agent's actual responses arrive as `agent.message` events, which belong in the transcript.

**Compaction marker.** When the session's context has been compacted, meaning summarized, an `agent.thread_context_compacted` event is recorded. The panel draws a divider labeled with the event's `processed_at`, the time at which the compaction was processed.

**Agent-to-agent traffic.** Messages between agents leave a trace on each side. Sending one emits `agent.thread_message_sent`, an observability event, to the sender's output stream. Its arrival writes `agent.thread_message_received`, a delivery event, to the input stream of the target thread. The panel labels the first "sent" and the second "delivered", and it does not infer arrival from the sent event alone.

**Ordering and paging.** Results are sorted by `processed_at`, ascending unless `order` is `desc`. A page holds at most 1000 events, which is also the default `limit`, and the panel passes a response's `next_page` value as `page` to continue.